# Review notes on a pull request: where the `try` belongs in a Claude tool loop (Python)

The submitted code uses the Anthropic Python SDK. `run_tool` executes whichever tool Claude requests in a `tool_use` block.

```python
try:
    for block in response.content:
        if block.type == "tool_use":
            result = run_tool(block.name, block.input)
            tool_results.append({"type": "tool_result", "tool_use_id": block.id,
                                 "content": json.dumps(result)})
except Exception as exc:
    print(exc)
```

**Comment 1.** Printing the exception tells the console and leaves Claude uninformed. A malformed date or an oversized attendee list should go back to the model as a `tool_result` block holding the error message and `is_error` set to true.

**Comment 2.** One response can hold several `tool_use` blocks. With the `try` around the entire `for`, the first exception skips the remaining blocks. Wrap each execution on its own, so that every call gets a result.

**Comment 3.** Successes and failures share one list. After the `for` finishes, the assistant's content goes into the history first, the complete list follows as a single user message, and then the next request is sent.

Suggested revision:

```python
while response.stop_reason == "tool_use":
    tool_results = []
    for block in response.content:
        if block.type == "tool_use":
            try:
                result = run_tool(block.name, block.input)
                tool_results.append({"type": "tool_result", "tool_use_id": block.id,
                                     "content": json.dumps(result)})
            except Exception as exc:
                tool_results.append({"type": "tool_result", "tool_use_id": block.id,
                                     "content": str(exc), "is_error": True})

    messages.append({"role": "assistant", "content": response.content})
    messages.append({"role": "user", "content": tool_results})

    response = client.messages.create(
        model="claude-opus-5-6",
        max_tokens=1024,
        tools=tools,
        messages=messages,
    )
```

In this version a good result is serialized with `json.dumps(result)`, a failure is reported with `str(exc)`, and both carry `block.id` as their `tool_use_id`.